**The SDK adds the beta header for me on Claude Managed Agents session calls. Do I need to think about it when listing the files the agent made?**

Yes. The automatic `managed-agents-2026-04-01` header covers `client.beta.sessions.*` calls. Deliverables come from a different place, the Files API, and `files.list` needs that same `managed-agents-2026-04-01` beta header before it can use `scope_id`.

The sequence is to wait until the session is idle, then fetch through the Files API with `scope_id=session.id`. That gives you what the agent wrote to `/mnt/session/outputs/`. Outcomes (rubric-graded tasks) add no special download path: this is the session-outputs mechanism that any session uses. Self-hosted sandboxes have no `/mnt/session/outputs/` directory.